Logging out and back in is the step that every employee in a Claude Enterprise organization should take once Anthropic has finished migrating the organization from Standard and Premium seats to the single usage-based Claude Enterprise seat. The instruction covers all roles: the Primary Owner, Owners and Users alike. It applies after the migration is complete, since users may not be able to access Claude while Anthropic is carrying out the conversion.